Delegating a task to Claude and having it completed end to end is the way of working that Anthropic places at 2026 in its account of how AI at work evolved. It rests on a connection to the user's desktop and files. The product that provides this connection, described in Anthropic's guide "Deploying Claude across your organization," is Claude Cowork.